A member of a Claude Team or Enterprise organization opens a plugin they made, wanting to add it to the organization's library, and sees no **Publish to org** at the top of the page. The button disappears when the organization takes no plugins from members. An Owner produces that state by choosing **Off** for the organization's **Publishing** setting, rather than **Requires review** or **Open**.